**Q: I'm new to security. What do people mean when they say small bugs get "chained," and why can't the usual tools catch that?**

The term is "exploit chain." An attacker takes several weaknesses that are each minor on their own and links them into a path to something serious. According to Anthropic, writing on October 6, 2026, this was a theme across the organizations in Project Glasswing, its limited access program for defenders of critical infrastructure. Existing cybersecurity tools can identify single vulnerabilities in a silo, Anthropic said, but exploit chains are much harder to trace. The danger lies in how the small weaknesses connect, not in any one of them.